**Questions and answers for developers about the Propper plugin**

*What does the plugin connect to?*
Propper, an e-signature plugin listed in the Claude marketplace, includes a connector, also named Propper, that connects to `mcp.propper.ai`. Alongside the connector, the plugin comes with skills for particular kinds of agreement work.

*Which skill helps put e-signature inside an application?*
That is `embed-signing-in-your-app`, whose description opens with "Build e-signature into an application". It covers how to authenticate against the API and how to create an agreement and place its fields from code.

*Does the signer have to switch to email to sign?*
With the approach that `embed-signing-in-your-app` helps build, a user signs inside the application's own UI instead of leaving for email.

*How does a document that is edited for each customer become reusable?*
The `build-gen-template` skill handles this case. It starts by finding the values that differ from one copy to the next. Those values are then swapped for merge fields, which are placeholders filled in for each new copy, and the data behind the fields is declared. The outcome is a reusable template in place of a document that gets rewritten every time.

*How do the two skills differ?*
The `build-gen-template` skill works on a document and converts it into a template. The `embed-signing-in-your-app` skill works on an application, helping it authenticate, create agreements, place fields and host the signing step.